**Shared strength rule for the CA and server certificates of an MCP tunnel**

The strength rule in the MCP tunnels certificate requirements (Claude Platform, research preview) is identical for the certificate authority (CA) certificate and the server certificate. The key is RSA 2048-bit or larger, or ECDSA P-256 or larger, and the signature is SHA-256 or stronger. Each certificate must also be within its validity period. The rule matters when certificates are issued through your own PKI, since the setup component complies automatically.